**Test traces on disk are not a leak**

Opening a round's `vN/traces/` folder during eval hill-climbing on a Claude-powered app reveals transcripts for held-out test cases next to the train ones. This is intended, because the final before/after pairs and the report both need them. Protection comes later, at the moment files are handed over for analysis, when only train files are included. The `/claude-api hillclimb` loop calls this separation the train/test wall.